**Does Claude Tag automation stop when the key's creator leaves?**

Suppose a script manages Slack channel settings for Claude Tag, Claude's role as a Slack teammate, and the primary owner who made the script's key leaves the company. The script's key keeps working. That behavior follows from the kind of credential involved: the beta Claude Tag API, open to Claude Enterprise organizations only, takes an Enterprise Admin API key, which belongs to the organization and not to the individual who generated it.